**Improving retrieval without slowing each search**

Some ways of improving Retrieval Augmented Generation put extra work on the query path. HyDE, short for hypothetical document embeddings, is an example: every search takes longer because of it. A team that wants to avoid per-query latency can instead pay up front, having Claude generate context for every chunk a single time when the vector database is created. The September 13, 2024 Claude Cookbook guide describes this ingestion-time approach under the name Contextual Embeddings.